The **Import & export** page in Claude Desktop's **Settings** can be missing, or can say import is off, for users of Claude for Government. Either the app is out of date or Anthropic has not yet enabled the import for your organization. Update Claude Desktop to the latest version first. If nothing changes, contact your administrator, who can ask Anthropic to enable it. Separately, an import dialog with no **Sign in to Claude for Government Web…** button means Anthropic hasn't enabled the web app import for your organization, and your administrator can request that too.